**My service already runs under an IAM role. I assumed best practice on Claude Platform on AWS was to mint a short-term API key at startup and call Claude with that. Correct?**

Usually not. A short-term API key is a time-limited bearer token derived from AWS credentials. If your service can generate one locally, it already holds the credentials needed for AWS Signature Version 4 (SigV4) request signing, so authenticating with SigV4 is normally the simpler route. The deciding question is where the credentials sit. When one process both holds the AWS credentials and calls Claude Platform on AWS, sign with SigV4. When the process that makes the API calls is separate from the one holding the credentials, a short-term key is the fitting choice.